When the Claude API rejects a credited retry of a refused request with a 400 error, each later attempt drops something. The opening attempt carries the partial response as a continuation plus the refusal's credit token. The next one drops the continuation and sends the original request, token still attached. The final one drops the token too, and it is left out if server tools already ran. This three-step order is how applications recover a rejected retry under fallback credit, the `fallback-credit-2026-07-01` beta.